**Q: Why would an edit to `SdkModel.php` in anthropic-sdk-php get flagged in review?**

That file is generated. In the Anthropic SDK for PHP, the generator writes both of these paths:

```
src/Core/Concerns/SdkModel.php
src/Core/Conversion/
```

REVIEW.md, the file of code review instructions in the anthropics/anthropic-sdk-php repository, tells reviewers to report a change to either one as Important, alongside functional bugs. The first path is a single file and the second is a whole directory. The rule appears under the heading "This repository's own rules", and it lists no exception for small or harmless-looking edits.